Opening pull requests and running tests is what happens when repositories are connected; reading and drafting is what happens when the material consists of documents. Along the way, Claude checks in with the user and follows through on the work. The units carrying out these tasks are called threads, and they belong to the redesigned Claude projects that Anthropic introduced in beta in Claude Code.